A Model Context Protocol (MCP) Specification Enhancement Proposal (SEP) presented too close to the soft freeze date has its vote postponed to the next review window, because voting must finish before that date and cannot be shortened. Voting stays open for the whole period, which is counted in calendar days. The sponsor starts it once the proposal has been presented and links the record from the SEP's pull request. This step is the recorded seven-calendar-day vote.